**Equal times do not settle the comparison**

Finding that a Security posture entry's `attested_at` equals `created_at` of your newest `attested`, `changed`, or `renewed` activity leaves three outcomes open in the Compliance API's daily check. The attestation may be out of effect (`review_due`, `check_passing`, `setting_changed`), an Expected result that you act on once per new state, with no activity to wait for, until a return to `in_force` resets it. It may be in force with a paired `status`, a Match. Or the `status` may not pair, a Look into that goes to Anthropic support once. The field to read is `state`, where `null` means `in_force`.